`ApiKey = null` is no longer needed beside `AuthToken = token` in a `WithOptions` modifier of the Anthropic C# SDK v13, because a credential passed there replaces the client's credential of any kind. The C# cloud platform clients are the exception: they ignore an `ApiKey` or `AuthToken` set through `WithOptions`. In the Go SDK v2, a credential option on a Claude API request replaces the client's credential for that request, so `option.WithHeaderDel("X-Api-Key")` can be dropped.

```go
client.Messages.New(ctx, params, option.WithAuthToken(token))
```